The Humach case study, a Claude customer story that names no specific model version, reports that Claude in Amazon Bedrock helps Humach's human agents resolve customer issues faster and more accurately. It does so by summarizing relevant information and providing context-aware suggestions, which reduces repetitive tasks. The case study also describes a benefit for clients of this customer experience provider: self-service knowledge that lets users find answers without speaking to a live agent.